Where does the token go? A developer at a ticket-resale marketplace has credentials for reading messages that Anthropic flagged, and he is hunting for a string to paste into the Python client's constructor.

On Claude Platform, nothing gets pasted. To read flagged messages through the beta Safety Cases API, part of the Compliance API, the SDK and the CLI pick up the `flagged_messages:read` access token from your CLI sign-in or your Workload Identity Federation settings. The client takes no key argument:

```python
client = anthropic.Anthropic()

item = client.beta.compliance.review.items.retrieve("msg_01XFDUDYJgAACzvnptvVoYEL")
```

Environment variables can get in the way. Before running the script, unset `ANTHROPIC_API_KEY`, `ANTHROPIC_AUTH_TOKEN`, and any other variable that overrides the token:

```bash
unset ANTHROPIC_API_KEY ANTHROPIC_AUTH_TOKEN
```

The argument to `retrieve` is an `item_id` from the `transcripts` list of a Safety Case, the record that Anthropic sends for investigation.